Five employees at a ceramics supply wholesaler have volunteered to try Claude features that are still in preview. The developer of the company's intranet wants to flag which existing roles already suit them, and two roles look alike at first glance.

One suffix separates them. On a Claude Enterprise custom role, read through the Admin API at `GET /v1/organizations/rbac_roles/{rbac_role_id}/permissions` with the `read:members` scope, an `organization` permission can carry one of two blanket actions:

- `capability_access_all` grants every product feature.
- `capability_access_all_ga` grants every stable feature, meaning those not labeled beta or research preview.

Only the first blanket action reaches preview features, so the intranet should compare the full action string and not match on the shared prefix. Neither action includes model access or the `permission_`-prefixed admin-panel permissions. `inference_hooks_inspection` is also left out, and a role holds it only through a row that names it.